**Vague prompts and required tool parameters**

*Our users type half-finished requests. When a tool needs a value they left out, does Claude always stop and ask?*

No, and the tendency differs between model families. Claude Opus is much more likely to notice that a required parameter is missing and ask the user for it. Claude Sonnet might ask too, especially if you prompt it to think before it outputs a tool request, but it might instead infer a reasonable value and go ahead with the call.

Treat these as tendencies in Claude API tool use rather than promises. The behavior is not guaranteed, and that caveat applies especially to more ambiguous prompts and to less capable models.